**Vendor assessment answers: encryption in a Claude Enterprise MCP tunnel**

An infrastructure team evaluating MCP tunnels, which connect Claude to MCP servers in a company network, recorded these answers.

**1. What is the scope of protection?**
The tunnel protects traffic between Anthropic and the tunnel stack in our network. Its TLS session spans one hop, from Anthropic to our proxy, and that hop carries the MCP requests along with the credentials inside them. Traffic between a member's app and Anthropic falls outside the session, and so does traffic between the proxy and the MCP server.

**2. How does Anthropic know that it has reached our proxy?**
The proxy presents a server certificate. Anthropic validates it against the tunnel's certificate authority (CA) certificates and disregards any that are revoked or expired. If the tunnel has no CA certificate, Anthropic doesn't connect.

**3. Who holds the private keys?**
We do. The CA's private key and the server certificate's private key both remain with us.

**4. Could a request meant for us be delivered to another customer?**
The TLS session prevents that outcome. A routing fault can't send one of our requests to a proxy that belongs to a different customer.

**5. Are all of our secrets hidden from intermediaries?**
No. When we send a credential to Anthropic, such as a token for one of our MCP servers or an OAuth client secret, Anthropic's content delivery network (CDN) can read it. The TLS session doesn't prevent that. We record this as a remaining risk, distinct from the protection described in answer 1.